**`sources.instructions` in a Claude Tag channel**

`sources.instructions` records where a Slack channel's Claude instructions come from, and it is a list. Instructions join the text of every level (Slack defaults, workspace and channel), so more than one origin can apply. When only the Slack defaults set text, the list has one entry:

```json
"instructions": [{ "type": "slack_default" }]
```

The field appears in channel reads with inherited values in the Claude Tag API, a beta that only Claude Enterprise organizations can use.